Leaves are the entries of an organization's Access Transparency transparency log (beta) on Claude Platform. Each leaf is a deterministic serialization of one event's documented fields. The order of operations is fixed: when an Access Transparency event becomes eligible to appear on the Compliance API's Activity Feed, Anthropic first appends it to the log as a leaf, and only then serves it on the feed.